**Q: My Messages API app switches Claude's effort by inserting a system message. I assume I can do the same thing inside a Managed Agents session?**

No, that assumption doesn't carry over. Per-message effort is the beta Claude Messages API feature in which a `role: "system"` message with `output_config.effort` sets a new effort level for later turns, and it is not available in Managed Agents. The way to control effort in Managed Agents is at the session level: set effort for the session by overriding the agent's model settings. If your design depends on inserting system messages to change the level between turns, that technique belongs to the Messages API, on a supported model, with the `mid-conversation-output-config-2026-07-01` beta header.